A patent attorney handling chemistry filings needs a model that can follow long technical specifications, read molecular structures and make sense of dense drawings. General benchmarks tell him little about those tasks.

Solve Intelligence reported on exactly these on Anthropic's Claude for legal teams page. The company said it benchmarks every frontier model on the hardest parts of patent work: multi-step reasoning over long technical documents, chemical structure recognition and complex diagram interpretation. Its verdict was that "Claude Opus 4.7 is a clear step up." Solve Intelligence added that this is how it keeps raising the bar across drafting, prosecution, search and litigation-grade claim charting. The assessment is Solve Intelligence's own and concerns Claude Opus 4.7.